**Q: I assumed the DataGrail plugin for Claude trains on customer data and acts without human oversight. Is that the case?**

Its Claude marketplace listing says otherwise on both points. The listing states that the DataGrail plugin is built on what it calls a "No-Compromise" architecture, and it attaches three assurances to that name: single-tenant isolation, human-governed actions and zero training on customer data. The second and third run directly against your assumption, since actions are described as governed by humans and customer data is described as not used for training. These are claims made in DataGrail's listing, which names the three properties without explaining how each one is implemented.